**How many people have picked up the Greptile plugin for Claude Code? Is there a number anywhere?**

The closest figure is an install count rather than a count of people: the Greptile plugin's listing on the claude.com plugin marketplace showed 56,611 installs. Greptile is an AI code review agent for GitHub and GitLab, and the plugin in question lets developers view and resolve its pull request review comments, run reviews on a working branch, and search their organization's knowledge base and coding patterns from Claude Code.